A team that already has a spreadsheet of test prompts and a working scoring function should not start from zero when evaluating its Claude API application. The spreadsheet supplies the cases, the scoring function is wrapped as the grader without a rewrite, and new code covers only the gap, such as a harness script that runs the app over the inputs. Building only what is missing is the first principle for finding an input set in `/claude-api build-eval`, the workflow for creating evals of Claude-powered apps.